Someone who would like to create an agent and run a session in a browser, without writing a request, can do so on self-hosted Claude Managed Agents. The tool for that is the console on the server itself. When the work belongs in a program or a script, there are three choices: Anthropic's official SDK, raw HTTP requests sent with cURL, or commands from the `ant` CLI.